**I ran `resized_size` on my scan and the image is still the same size. Bug?**

No bug: Anthropic's Python helper only does arithmetic, returning the dimensions Claude would resize to.

```python
import math


def count_image_tokens(width: int, height: int) -> int:
    return math.ceil(width / 28) * math.ceil(height / 28)


def resized_size(
    width: int,
    height: int,
    max_edge: int = 1568,
    max_tokens: int = 1568,
) -> tuple[int, int]:
    def fits(w: int, h: int) -> bool:
        return (
            math.ceil(w / 28) * 28 <= max_edge
            and math.ceil(h / 28) * 28 <= max_edge
            and count_image_tokens(w, h) <= max_tokens
        )

    if fits(width, height):
        return (width, height)
    if height > width:
        resized_h, resized_w = resized_size(height, width, max_edge, max_tokens)
        return (resized_w, resized_h)

    aspect_ratio = width / height
    lo, hi = 1, width
    while lo + 1 < hi:
        mid = (lo + hi) // 2
        if fits(mid, max(round(mid / aspect_ratio), 1)):
            lo = mid
        else:
            hi = mid
    return (lo, max(round(lo / aspect_ratio), 1))


print(resized_size(1075, 1520))  # (924, 1307)
```

That output uses the standard-tier defaults. Changing the pixels is your image library's job; with Pillow, call `image.resize(resized_size(*image.size))`. On a high-resolution-tier model, pass `max_edge=2576` and `max_tokens=4784` instead.